# Worked example: reading the agent returned by Archive Agent on Amazon Bedrock

A developer has called the beta Archive Agent endpoint of Claude Managed Agents on Amazon Bedrock (`POST /anthropic/v1/agents/{agent_id}/archive`) and wants to log the creator, the execution role and the model. Anthropic's example `BetaManagedAgentsBedrockAgent` object serves as the input.

At the top level, the object has `"type": "agent"` together with `id`, `archived_at`, `created_at`, `created_by`, `description`, `mcp_servers`, `metadata`, `model`, `multiagent`, `name`, `resource_arn`, `skills`, `system`, `tools`, `updated_at`, `version` and `execution_identity`. Three of those fields are needed here:

```json
"created_by": {
  "arn": "arn:aws:iam::111122223333:role/ExampleRole",
  "role_id": "AROAEXAMPLEID",
  "type": "role_actor"
},
"execution_identity": {
  "role_arn": "arn:aws:iam::111122223333:role/ExampleAgentRole",
  "type": "aws_role"
},
"model": {
  "id": "us.anthropic.claude-sonnet-5-5",
  "effort": {
    "type": "low"
  },
  "inference_geo": "inference_geo",
  "speed": "standard"
}
```

The creator comes from `created_by`. Its type is `role_actor`, and it identifies an AWS IAM role in two ways: `arn` holds the role's Amazon Resource Name, ending in `role/ExampleRole`, and `role_id` holds `AROAEXAMPLEID`.

For the execution role, the developer reads `execution_identity`, whose type is `aws_role`. Here the key is called `role_arn`, not `arn`, and it names a different role, `ExampleAgentRole`.

The model entry is an object with four members. Its `id` is `us.anthropic.claude-sonnet-5-5`, `speed` is `"standard"`, and an `inference_geo` field is present. Effort is nested, so the value `low` is found at `model.effort.type`.

The resulting log line records `ExampleRole` as creator, `ExampleAgentRole` as execution identity, and `us.anthropic.claude-sonnet-5-5` as the model.